When a Claude Code conversation about a commerce agent turns to prompt caching, evals, merchant operations, trust and safety, UI as tools, or the architecture, a matching skill can load into it. The trigger is the match between the conversation and the skill. These six topics correspond to the six skills bundled, alongside four commands, in the Claude Code plugin of the open-source Claude for commerce blueprint.